A general counsel has one meeting to document in which the board debated an acquisition at length and also cleared several routine matters. She can't decide how much of the talk to put on paper.

The board-minutes skill in the corporate-legal plugin of Anthropic's claude-for-legal repository calls deciding how much discussion to capture the hardest part of minutes. It settles the question by having Claude follow the house format from the seed documents exactly, the seed documents being the company's own minutes that serve as the template. Three formats are recognised: long-form narrative, action minutes and hybrid.

If her company's format is hybrid, major items receive full narrative. The skill names acquisitions, financials and significant approvals as major items. Routine items are action-only. The acquisition would then be written out in narrative, and the routine matters would record just the presentation and the action.